# Code review: git credentials in a self-hosted runner Dockerfile

This change targets a shared runner image for a Claude Code self-hosted environment (public beta, Team and Enterprise plans).

```dockerfile
COPY org-wide-token /workspace/token
COPY askpass.sh /workspace/askpass.sh
RUN git config --system core.askPass /workspace/askpass.sh
```

**1. Remove the organization-wide token.** Any credential in the image is available to each session that the image runs, whoever launched it. Move push access to the wrapper script: it should exchange the session JWT with our token service for a short-lived, least-scoped token based on the session's creator. That design pairs with one ephemeral container per session, which requires `--capacity 1`. If these runners sit behind a self-hosted Agent Proxy, the JWT exchange needs a runner that registers directly.

**2. If something must stay in the image, narrow it.** Scope it as tightly as the git host permits. The options are an SSH deploy key for a single repository with a `url.<base>.insteadOf` rewrite, a `credential.helper` that returns a minimally scoped token, or `GIT_SSH_COMMAND` aimed at a narrowly scoped key.

**3. `core.askPass` won't take effect.** The runner clears it for its built-in clone and fetch. An askpass helper has to be named in the `GIT_ASKPASS` environment variable.

**4. Sessions can write to `/workspace` in our layout.** The runner's own git executes the `GIT_ASKPASS` program while cloning or fetching, so the script belongs where sessions can't modify it. The rule also covers a `GIT_SSH_COMMAND` program and any key or file on the command line.

**5. Our checkout directories belong to another uid.** Git will refuse them without `safe.directory`.

A revision for points 3 to 5, with `/opt/runner` not writable by sessions:

```dockerfile
COPY askpass.sh /opt/runner/askpass.sh
ENV GIT_ASKPASS=/opt/runner/askpass.sh
RUN git config --system --add safe.directory '*'
```